**Only sessions hold transcripts, so do the data rules stop at `/v1/sessions`?**

*Seems like agent definitions and environments are just config. Are they outside the Managed Agents data handling terms?*

They are covered too. The data handling terms for Claude Managed Agents (beta) apply to three endpoints:

- `/v1/agents`
- `/v1/sessions`
- `/v1/environments`

Two terms hold across them. First, Managed Agents is not eligible for zero data retention (ZDR), except for self-hosted Managed Agents under Legacy ZDR. Second, Managed Agents is not eligible for HIPAA, which applies to all of its sub-features. You're right that sessions are the stateful resources whose transcripts persist until you delete them, but `/v1/agents` and `/v1/environments` sit under the same terms as `/v1/sessions`.